**What drives advisor cost, and two ways to shrink it**

The advisor tool (type `advisor_20260301`, in beta under the header `advisor-tool-2026-03-01`) lets a faster executor model on the Claude Messages API consult a more capable advisor model partway through generation. Of everything the advisor costs, the tokens it writes are the biggest share. Developers often assume the request's top-level `max_tokens` limits that output, but it does not apply to the advisor.

Two controls do apply. The first is a request for brevity written in the prompt. The advisor is shown your system prompt and user messages as quoted context describing the executor's task. An instruction that speaks to the advisor directly is therefore obeyed much more reliably than a third-person remark about it. This remains a soft request.

The second control is a `max_tokens` field inside the tool definition, which caps the advisor's thinking and text together on every call. In Python:

```python
tools = [
    {
        "type": "advisor_20260301",
        "name": "advisor",
        "model": "claude-opus-5-6",
        "max_tokens": 2048,
    }
]
```

Here Claude Opus 5.6 is the advisor. The field is a hard ceiling, suited to cases where cost or latency needs a guaranteed bound. It does more than cut text off, though: the server tells the advisor how many tokens remain in its budget, and the advisor fits its answer to that budget.

When the goal is a lean toward shorter advice with no risk of a cut in the middle of a thought, use the prompt request, or use the prompt request and the cap together. The tool-level `max_tokens` option belongs to the Messages API; Managed Agents does not offer it for the advisor.